**Q: Our requests carry no beta headers today. Will introducing one halfway through a conversation throw away what's cached?**

It didn't in Anthropic's October 21, 2026 test. The case matters because a first per-message effort change may send a beta header for the first time mid-conversation. Anthropic tried this on the Messages API with 5,000-token conversations on Claude Fable 5.1, Claude Opus 5.5, Claude Sonnet 5.5, and Claude Haiku 5.5, and with 100,000-token conversations on all but Claude Fable 5.1, all with one-word replies. The request carrying the new header read everything the previous request had cached, 54 times out of 54. A system message sent with no beta header did the same, 15 times out of 15.